Take the homepage URL of your app, keep the hostname, and drop `www.` if the hostname begins with it. Applied to `https://www.example.com`, that leaves `example.com`. The result is what Sign in with Claude, a beta service, calls the app's domain, and it's the domain that you prove you control when you publish the app from the Claude Console.